**CMEK guides: what an EFS customer skips and substitutes**

Anthropic's CMEK (customer-managed encryption key) guides, one for each cloud, are what a platform's customer follows to create a key for Enterprise Frontier Safeguards (EFS) on Claude Platform. Three adjustments apply on every cloud. Parts headed "In Claude", and anything about the Claude Console, are skipped because the platform company handles them. Requests for an Anthropic organization ID are answered with the platform's ID, even when the customer's company has an organization of its own. Any instruction to contact Anthropic means contacting the platform company.